**Figures 1-4 and Figures 5-8 in the S&P Global earnings preview template**

The report template of the earnings-preview-beta skill, part of the S&P Global plugin in anthropics/financial-services, numbers eight figures, and all eight cite S&P Capital IQ. The first four describe the company's own financials, while the last four cover its stock price and its competitors.

| Company financials | Stock and competitors |
|---|---|
| 1. Quarterly Revenue & Diluted EPS | 5. 1-Year Stock Price with Earnings Dates |
| 2. Margin Trends (Gross & Operating %) | 6. Stock Performance vs. Competitors, 1 year, indexed to 100 |
| 3. Revenue Growth y/y (%) | 7. LTM P/E vs. Competitors |
| 4. Business Segment Revenue (table) | 8. Competitor Comparison (table) |

Each group ends in a table. Figure 4 reports each segment's latest-quarter revenue in $M, its % of total and its y/y change. Figure 8 lists ticker, company, market cap ($B), LTM P/E, NTM P/E, YTD % and 1-Yr %, and marks the subject company's row with `class="highlight-row"`. LTM and NTM stand for last and next twelve months, and P/E is the price-to-earnings ratio.

The interactive charts depend on Chart.js 4.4.7 (`chart.umd.min.js`), which the template loads from the jsDelivr CDN along with chartjs-plugin-annotation 3.1.0. Each of those two script tags includes `crossorigin="anonymous"` and a sha384 `integrity` hash. The report is a single HTML file with its CSS embedded rather than linked. A responsive layout and `@media print` rules let the figures serve on screen and on paper, within a target of 4-5 printed pages.